On Claude Platform, Enterprise Frontier Safeguards (EFS) Transcripts, which are readable copies of prompts and responses, leave out four things supplied by the business serving the customer: its system prompt, tool definitions, MCP server definitions, and output schemas. A customer who holds the bucket and sends requests might still infer text added to those requests, so the omission is no reason to put secrets there.